`/fork`, `/subtask`, and `/branch` are three Claude Code commands that split work off a conversation in different ways. `/fork` copies the conversation into a new background session while you keep working in the original, or starts a forked subagent when agent view is turned off. `/subtask` hands a side task to a subagent whose result comes back into this conversation. `/branch` switches you into a copy yourself.